**Q: I figured that naming plugin agents by technology, like a Python expert and a TypeScript expert, is the pattern for agents that users pick manually. True?**

No, it is tied to automatic selection. The component-patterns reference in the plugin-structure skill of Anthropic's plugin-dev plugin calls that layout capability-based organization, and lists three situations for it: technology-specific agents, a focus on domain expertise, and automatic agent selection. Manual invocation appears under a different pattern, role-based organization.

The capability-based example for a Claude Code plugin has four files in `agents/`. `python-expert.md` is Python-specific, `typescript-expert.md` is TypeScript-specific, `api-specialist.md` handles API design, and `database-specialist.md` handles database work. As the same reference describes activation, when a task arrives Claude Code evaluates capabilities and selects an agent.